**Q: Our identity provider has no discovery document, and its sign-in callback comes from a different host than the authorization page. Can a managed MCP server in Claude Desktop still use OAuth with it?**

On third-party (3P) deployments, Claude Desktop v1.24012.0 (2026-07-21) added three fields to managed MCP (Model Context Protocol) servers for these cases:

- `oauth.authorizationUrl` and `oauth.tokenUrl` are for identity providers that do not serve a discovery document. You state the authorization and token URLs yourself.
- `oauth.additionalRedirectReferrerHosts` allows sign-in callbacks from hosts other than the host of the authorization URL.

For your provider, set the two URL fields and list the callback's host in `oauth.additionalRedirectReferrerHosts`.